**`USER_EXAMPLES` in the Claude Cookbook synthetic test data recipe**

`USER_EXAMPLES` is the Python list of earlier test cases in the Claude Cookbook recipe "Generate synthetic test data for your prompt template", which runs on the Claude API with `claude-sonnet-5-5`. Each test case is parsed into `extracted_variables`, a dictionary that maps the prompt template's variable names to their generated values, and is then appended to the list. The notebook's helper `get_test_data` takes the template, this list and the planning text (Claude's plan for the test data), so its next call uses the accumulated cases as examples.

```python
USER_EXAMPLES.append(extracted_variables)
result = get_test_data(prompt_template, USER_EXAMPLES, planning_text)
```